**Making 8D redactions checkable**

An invisible redaction has been checked by nobody, which matters when the document goes to a customer in a contractual format. Each edit to an internal 8D report is therefore laid out in four columns: Location, Internal, Customer version and Why. A sample row reads D2, "480 parts, $18,400 at standard cost", "480 parts", Cost. The instruction to hand over such a reviewable diff, and never a silently filtered document, is given to Claude by the root-cause-capa skill in Anthropic's Claude for Manufacturing plugin.